The install scope check is a step in the `cold-start-interview` skill of the ip-legal plugin (anthropics/claude-for-legal) that comes before the orientation. If the working directory is inside a project rather than the user's home directory, Claude warns once that the plugin may be project-scoped, meaning it can read only files in that directory. It then asks the user to confirm before proceeding: continue with project scope and move files into the folder, or pause and reinstall user-scoped as described in QUICKSTART.md. When the working directory is the home directory, Claude skips the check silently.